Ravi administers a company with several workspaces, and he wants only the infrastructure group's channels to be able to ask Claude about pages and on-call rotations. His plan was to save the connection first and trim access afterwards.

The order matters. In Claude Tag, the first credential added for a service such as PagerDuty from the **Claude's connectors** tab is on in every workspace and channel as soon as it is saved. The moment Ravi clicks **Connect**, Claude could read incidents everywhere.

To give the PagerDuty connector narrower reach, he should look at where a new connector applies before saving it. This is especially relevant if he uses a read-write key, which lets Claude acknowledge and resolve incidents and should be on only in a private incident channel.